Two Claude models with the same base input price can charge different amounts to retrieve cached prompt content. Claude Sonnet 5 and Claude Sonnet 5.6 both list $2 per million input tokens, yet a retrieval costs $0.20 on the first and $0.10 on the second. The reason is the cache hit multiplier: 0.05x for Sonnet 5.6 and 5.5 ($0.10) and for Opus 5.6 and 5.5 ($0.20), 0.025x for Fable and Mythos 5.1 and 5.2, and 0.1x for all other models, Sonnet 5 included.